`BetaManagedAgentsWebFetchToolConfigParams` and `BetaManagedAgentsWebSearchToolConfigParams` configure the web fetch and web search tools of the Claude Managed Agents (beta) agent toolset in the Anthropic Rust SDK. Setting `.enabled(false)` on each and passing them to the toolset's `.add_config(...)` switches both off. Enable these tools only for a job that needs the web.

```rust
let toolset = BetaManagedAgentsAgentToolset20260401Params::new()
    .add_config(BetaManagedAgentsWebFetchToolConfigParams::new().enabled(false))
    .add_config(BetaManagedAgentsWebSearchToolConfigParams::new().enabled(false));
```